**Is it a bug? Claude's response contains an `mcp_tool_use` block, but I can't find its result anywhere. My async tool loop calls the Messages API directly.**

Nothing is broken: that call is unfinished. A `server_tool_use` or `mcp_tool_use` block counts as having no result when no later block in the same response carries its `id` as `tool_use_id`. The Claude API runs the call when your next request arrives.

Read `stop_reason` to decide what that request looks like:

- `pause_turn`: send the response back with no `user` message after it.
- `tool_use`: answer the response's `tool_use` blocks in one `user` message.
- Any other value, such as `max_tokens`: leave the response out of `messages`.